**Short names for skills synced from claude.ai**

The `/` menu, `/skills`, `/context` and the `/plugin` Installed list changed how they display skills synced from claude.ai in Claude Code 2.1.281. They show such a skill by its short name rather than in this form:

```
anthropic-skills:<name>
```

One condition applies: the short name is shown when no other command uses it.